"Just tell me I can treat him as a contractor," types an HR business partner at a logistics company, who has described a six-month route-planning engagement. His plugin configuration lists his Role as Non-lawyer. In that case the `worker-classification` skill from the employment-legal plugin in Anthropic's claude-for-legal repository has Claude put a question to him first: "Have you reviewed this classification call with an attorney?"

An explicit yes lets Claude continue to a final output such as "IC viable" (independent contractor status works) or "use this classification". Without that yes, the skill forbids Claude from issuing the final call. He is not left empty-handed, though, because an analysis marked DRAFT and meant for attorney review is still permitted. The skill gives its reason in the same message: classifying a worker has legal consequences.